**When is a wildcard `subject_prefix` the right call?**

*We run four worker roles in one AWS account, and we really do want them all acting as the same Anthropic service account. Is a broad match acceptable?*

That is the one situation where broadening fits. In a Workload Identity Federation rule for the Claude API, `subject_prefix` is matched against the IAM role ARN in the STS token's `sub` claim. Widen it, for example to `arn:aws:iam::123456789012:role/*`, only if multiple IAM roles should map to the same service account. Check that example against your intent, because it names no particular role in the account. In every other case, match the exact ARN, such as `arn:aws:iam::123456789012:role/inference-worker`, and keep the rule as specific as the workload allows.